**Cosine distance scores from `VectorIndex`**

The cosine distance score accompanies each search result from `VectorIndex`, the custom Python vector database class in the Claude Academy course "Claude with Google Cloud's Vertex AI". A lower score means the content is more similar to the query. In the course's RAG (retrieval-augmented generation) example, the question "What did the software engineering dept do last year?" returns two chunks: "Section 2: Software Engineering - Project Phoenix Stability Enhancements" at 0.71 and the Methodology section at 0.72.